List Invites (`GET /v1/organizations/invites`) in the Claude API takes six query parameters, and none of them is required. Three control pagination: `after_id`, `before_id` and `limit`. The other three filter the results: `email` narrows by the address that an invite was sent to, `roles[]` narrows by role, and `statuses[]` narrows by invite status.